Spending caps on a grant-proposal drafting service keep being reached earlier than the team's spreadsheet predicts. The spreadsheet prices every token at the rate of `claude-sonnet-5`, the agent's own model, although the agent also asks `claude-opus-5-6` for guidance on structure.

That second model is an advisor in Claude Managed Agents (beta), and its consultations are billed at the advisor model's rates. They also count against a session budget, priced at the advisor model's list price. A budget's amount is in cents, so "500" means $5, and consultations draw on it.

To correct the forecast, read the token counts in the advisor thread's usage and price them as advisor-model tokens. The same tokens are included in the session's usage totals as well, so adding advisor thread usage on top of the session totals would count them twice.